**Timeline: two replicas, one refresh token**

In Linked billing, part of the Claude Platform OAuth beta (behavior can change, and it might not suit production use), an operator renews a customer's OAuth access token by sending that customer's refresh token. A refresh token works once. The only exception is a single repeat within 30 seconds, meant for recovering an answer that was lost. This timeline shows a refresh service with two replicas and no shared lock.

| Time | Event |
|---|---|
| 0 s | Replicas A and B both read refresh token R1 from the store. |
| 1 s | A sends R1. The response holds a new `access_token` and a new `refresh_token`, R2, with lifetimes in seconds in `expires_in` and `refresh_token_expires_in`. |
| 2 s | A stores R2, which replaces R1. The earlier access token will stop working within a few minutes. |
| 45 s | B, delayed, sends R1. More than 30 seconds have passed since its first use, so the customer's connection ends. |

The operator must now link this customer again. An HTTP client or proxy that resends the request late causes the same outcome.

**What prevents it**

- One service does the refreshing, with one refresh in flight per customer.
- Replicas share a lock, taken before reading the customer's stored tokens and released only after the new ones are stored. B would have read R2.
- Automatic retries are off for the refresh request, in the HTTP client and in every proxy.
- The new refresh token is saved before the new access token is used.

Failures need the same care. Don't resend a token by reflex after a failed refresh: certain retries end the connection, and certain failures call for pausing refreshes for every customer.